Anthropic's October 27, 2026 announcement of its agreement with the General Services Administration (GSA) included a forward-looking item alongside the 40% government discount on Claude Enterprise, Claude for Government, and the Claude API. Anthropic said a program to help government agencies implement Claude would follow in the coming weeks after the announcement.